`client.user_profiles.action_urls.create()` is the method in Anthropic's Python SDK that creates a Verification Portal enrollment link. It takes the user profile's ID as its first argument and an `action` whose `type` is `enroll_end_user`. The returned object holds the link in its `url` attribute.

```python
client = anthropic.Anthropic()

action_url = client.user_profiles.action_urls.create(
    "uprof_011CZkZCu8hGbp5mYRQgUmz9",
    action={"type": "enroll_end_user"},
)

print(action_url.url)
```

On Claude Platform on AWS, the link comes from `client.beta.user_profiles.create_enrollment_url()` instead.